About 7 years (2555 days) is how long a review file lasts by default in an Enterprise Frontier Safeguards (EFS) S3 bucket, measured from its latest write or replacement and adjustable from 1 to 9999 days. A transcript lasts 28 days, which is also the ceiling; the floor is 1, and the number should change only at Anthropic's direction. It then remains 3 more days as a noncurrent version. A review summary takes whichever period is shorter. In the Terraform file, the two periods are `review_expiry_days` and `transcripts_expiry_days`.